# Worked Example: Turning Thinking Off in the Claude API

A developer wants to send a Claude API request with thinking turned off. Two values of `thinking.type` do this: 'disabled' and 'between_tools'. The second has an extra property, since any short progress updates the model writes between tool calls are returned as thinking blocks.

The Claude Models API describes which types a model accepts in its `ThinkingTypes` object. Suppose two of its keys read as follows. The values are illustrative and describe no particular model.

```json
{
  "between_tools": { "supported": true },
  "disabled": { "supported": false }
}
```

**Reading `disabled`.** This key is false exactly when a request that sends 'disabled' gets a 400 from the model. Here it is false, so sending 'disabled' would produce a 400. The key is true on a model that does not support thinking.

**Reading `between_tools`.** The rule is parallel: the key is false exactly when sending 'between_tools' gets a 400 from the model. It is true here, so the model accepts the type.

**Allowing for other rejections.** A true value does not guarantee success. A request that sends 'between_tools' or 'disabled' can still be rejected for another reason, such as an effort level that the model does not allow with thinking off.

Effort levels appear in `EffortCapability`, which gives effort (reasoning_effort) capability details. It has a `supported` boolean and one field for each level: `low`, `medium`, `high`, `xhigh` and `max`. Every level is a `CapabilitySupport` object (a single `supported` boolean), and `xhigh` alone may be null. These fields say whether the model supports each level.